Per-session configuration changes split a Claude Managed Agents team (beta) into two groups. The lead agent and its own copies, rostered as `{type: "self"}`, run with the changed settings. A test writer or any other stored agent named by ID in the roster keeps its as-created configuration, because nothing propagates to it. This is how overrides behave when a session is created with `agent_with_overrides`.